Two questions go to your Anthropic account team when you plan to give end customers zero data retention (ZDR) in promptable offerings on Claude Platform. First, do the models you offer fall among the certain models that need terms beforehand? Second, what is the date for setting up user profiles, the per-customer records that attribute Claude API requests? With standard data retention, any Claude model can be offered without those terms, which are known as the ZDR terms.